Developers keep messaging Kwame, a platform engineer, to say their coding assistant stopped responding because they ran out of allowance. He wants to see the problem before the messages arrive and handle the requests in one place.

Anthropic describes a typical Claude Code adoption dashboard in Google Cloud Monitoring, built from Claude Code's OpenTelemetry metrics. It shows active developers, the number of sessions over the last 24 hours, and total tokens consumed. It also shows blocked requests, which occur when developers hit spend caps enforced by the Claude apps gateway, the self-hosted service between Claude Code and Claude on Google Cloud. Anthropic suggests pairing the blocked-requests metric with an existing ticketing system, so that developers have a workflow for requesting a cap increase. Kwame watches the metric and routes requests through tickets instead of chat.